Claude Fable 5.1 and Claude Mythos 5.1 share one advisor list when either serves as the executor (the model doing the task, set in the top-level `model` field) for the beta advisor tool. Four models may be consulted as the advisor: `claude-mythos-5-2`, `claude-fable-5-2`, `claude-mythos-5-1` and `claude-fable-5-1`. The Opus, Sonnet and Haiku families are absent from this list entirely, so even Claude Opus 5.6 cannot advise them.